Authors have wide latitude when presenting how a Claude API application lost reasoning on a preserved-thinking model like Claude Haiku 5.5 and how the loss was repaired. They may not, however, reorder the sections or omit a required column such as `First-break turn` from the table of causes. Sections run assumptions, baseline, causes found, changes, causes measured and decided, reasoning lost by routing, production setting with CI replay and alert, then next step. Those two constraints make up the whole report skeleton of a preserved-thinking migration.